**Server-side fallback and Microsoft Foundry**

Server-side fallback, the beta feature in which the API retries a refused request on another model through the `fallbacks` parameter, is not available on Microsoft Foundry. Its supported platforms are the Claude API and Claude Models on Google Cloud (Anthropic managed), both in beta. An application that calls Claude through Microsoft Foundry has two alternatives: use client-side fallback, or write its own retry logic for refused requests.